**Of the scopes that can read Claude Enterprise plugins, are they interchangeable?**

For `GET` calls they nearly are, and for validation they are not. The Plugins API accepts three scopes on all of its `GET` endpoints, archive downloads included: `read:plugins`, `read:org_audit` and `read:compliance_org_data`. The last one works only while the Compliance API is on for you.

Marketplace validation, which checks marketplace content before you connect it, separates them. `read:plugins` is the only one of the three that may call `POST /v1/organizations/plugin_marketplaces/validate_repository` or `POST /v1/organizations/plugin_marketplaces/validate_archive`. A tool that lists plugins and also checks a Git repository can do both jobs with `read:plugins` alone, whereas either of the other two read scopes covers only the listing. None of the three allows writes.